**Binti's three Claude-powered features compared**

Binti, a technology company that serves child welfare agencies, uses Claude, Anthropic's AI model, to power three core features. They differ in who supplies the input and in what comes back.

| Feature | Who provides input | Input | Result |
|---|---|---|---|
| Binti Form and Case Note Completion | Social workers | Recorded family meetings or uploaded handwritten notes | AI-drafted documentation ready for review |
| Chat with Binti AI | Social workers | Natural-language questions about case information | Answers that cite their sources |
| Binti Translate | Families | Forms completed in their preferred language | Responses automatically translated for caseworkers |

**Binti Form and Case Note Completion** addresses writing. A worker can upload a recording immediately after a home visit, even from the car, and find drafts already prepared on returning to the office. The output is a draft for the worker to review.

**Chat with Binti AI** addresses searching. Instead of going through hundreds of pages of documents, a worker asks a question in ordinary language. Every answer comes with cited sources, and the feature includes feedback mechanisms for continuous improvement.

**Binti Translate** addresses language, and it is the one feature of the three that begins with the family rather than the worker. According to Anthropic's case study on Binti, it reduces interpretation costs while ensuring that non-English-speaking families can fully participate in the process.